**Q: When did Claude Code become available to government agencies, and is it a separate app from the one companies use?**

Anthropic announced on July 7, 2026 that Claude Code and Claude Cowork were available in public beta in Claude for Government Desktop. That desktop product is built on the same application that Anthropic's commercial customers use. Its delivery is through a FedRAMP High authorized environment. The release at announcement was a public beta, and it brought both tools to the government desktop together: Claude Code, for building and modernizing software, and Claude Cowork, for delegating work on desktop files to Claude.